# How to send a local file to a connector from Claude Code

File transfers, a beta feature, let Claude Code send a file from your computer to a claude.ai connector (an outside service linked to Claude over MCP) that supports them.

**1. Check your session and settings.** You need all of the following:

- An interactive local session started in the terminal or VS Code.
- Claude Code v2.1.333 or later.
- Feature-flag fetching turned on.
- Code Mode turned off.
- No custom value for `ANTHROPIC_BASE_URL`.

**2. Check the connector.** It must have been added in claude.ai from the Anthropic Directory. Google Drive, Gmail and Microsoft 365 are different: they use their own file tools instead.

**3. On a Team or Enterprise plan, ask an Owner.** An Owner has to turn on **File uploads to connectors** at **Organization settings > Connectors**. Some organizations can't use file transfers, in which case the Owner can't turn the setting on. The setting gives an Owner no way to block uploads to Google Drive, Gmail or Microsoft 365.

**4. Ask Claude and name the file.** It can be up to 499 MiB.

```text
Attach ./reports/q3-summary.pdf to the ticket I opened today
```

**5. Approve the permission prompt if one appears.** A prompt comes before the first transfer from your computer to each connector other than Google Drive, Gmail and Microsoft 365, including in auto and `bypassPermissions` modes. If you are in `dontAsk` mode, that first transfer fails, so switch to another permission mode and approve it there.